**Q: Which Python module holds the toolset helpers for self-hosted Managed Agents, and where will my agent's skills end up on disk?**

Import both helpers from `anthropic.lib.tools.agent_toolset`. `AgentToolContext` is an async context manager that you open with a working directory, your SDK client and the session ID, taken here from the claimed work item `work`:

```python
from anthropic.lib.tools.agent_toolset import (
    AgentToolContext,
    beta_agent_toolset_20260401,
)

async with AgentToolContext(
    workdir="/workspace", client=client, session_id=work.data.id
) as env:
    tools = beta_agent_toolset_20260401(env)
```

Because `workdir` is `/workspace`, the session's skills are downloaded to `/workspace/skills/<name>/`, one directory per skill. The resulting `tools` list is what the session tool runner, `client.beta.sessions.events.tool_runner()`, takes as its `tools` argument. Managed Agents is in beta on the Claude API and Claude Platform on AWS.